An astronomy club's stargazing planner offers `claude-opus-5-6` a weather function, and the Bash script decides when to run it by searching the reply for phrases like "let me check". The developer still has no dependable way to learn which function is wanted or for which city.

Claude's tool use supplies a structured signal. A `tool_use` block in the Messages API response tells the caller to send a result back:

```json
{"type": "tool_use", "id": "toolu_abc123", "name": "get_weather", "input": {"location": "Paris"}}
```

Its `name` identifies the tool, `input` holds the arguments, and `id` identifies this particular call. Because `content` is an array, the script can filter it by type with `jq`, where `response` holds the captured JSON:

```bash
echo "$response" | jq '.content[] | select(.type == "tool_use")'
```

The planner then runs `get_weather` for Paris and returns the output in a `tool_result` block whose `tool_use_id` is `toolu_abc123`.